An in-house lawyer at a software company faces a stack of contracts to sort, a weekly hunt for regulatory changes, and a long-running matter whose earlier drafts she keeps digging up again.

Anthropic's article "Claude for the legal industry" points to two places for this work. In Claude Cowork, the legal connectors (links to outside systems) and plugins (packages of common legal tasks) are available for work that spans many documents. Examples are triaging a batch of contracts, clearing a product feature for launch, and drafting a note on regulatory developments for the board. Scheduled tasks in Cowork can automate recurring work, such as weekly regulatory update sweeps or intake triage.

For the long-running matter, Projects gives matter teams a persistent workspace where precedents and prior drafts are retained across every conversation.